Shadow mode is the Inference hooks state in which verdicts are produced but not applied. A Claude Enterprise organization's AI security server receives whatever the organization chose to check, drawn from live traffic, and answers allow or deny just as it would under enforcement. Requests continue to the model regardless, including those the server denies and those for which it can't be reached. The mode exists so that a policy can be tuned on the organization's real traffic before enforcement begins.